# Four mistaken assumptions about OpenTelemetry and the Claude API in C#

Developers adding OpenTelemetry tracing to Claude API calls in C# can go wrong in the following ways. A span here means one traced operation, and a tracer provider is the OpenTelemetry object that receives spans.

**"I hand my tracer provider to the client."** The Anthropic C# SDK has nowhere to put one. Delivery works by subscription: each tracer provider that has called `AddSource` for the SDK's name receives the spans.

**"The name and timing of the subscription are flexible."** Both are specific. The string is `com.anthropic.sdk.csharp*`, ending in an asterisk, and the provider that adds it must be in place before the first SDK call you intend to trace.

```csharp
using var tracerProvider = Sdk.CreateTracerProviderBuilder()
    .AddSource("com.anthropic.sdk.csharp*")
    .AddConsoleExporter()
    .Build();
```

**"To silence one noisy client, I have to drop the subscription."** A narrower switch exists. The `OpenTelemetry` property of `AnthropicClient` accepts `false` as well as a settings object (the object form is where `Traces.ContentMode` goes). Setting `false` stops spans for that one client.

```csharp
AnthropicClient quietClient = new() { OpenTelemetry = false };
```

**"Code that skips the SDK cannot be linked to API spans."** It can. With raw HTTP or some other client, write the active span's trace context, the information that identifies the current trace and span, into the outgoing request's headers. `TraceContextPropagator` and `PropagationContext` come from `OpenTelemetry.Context.Propagation`, and `Activity` comes from `System.Diagnostics`.

```csharp
new TraceContextPropagator().Inject(
    new PropagationContext(Activity.Current?.Context ?? default, Baggage.Current),
    request,
    (carrier, key, value) => carrier.Headers.Add(key, value));
```

In that call, `request` is your HTTP request, and the lambda adds each key and value as a header.